**How do I mark a release of my Claude Code plugin in git? Is there a naming convention I'm supposed to follow?**

Claude Code has a shell command for this, run outside a session:

```bash
claude plugin tag [path] [options]
```

It creates an annotated git tag named `<name>--v<version>`, with two hyphens between the plugin name and the `v`. A plugin called `formatter` at version 1.0.0 gets the tag `formatter--v1.0.0`, and the command reports `Created tag formatter--v1.0.0`.

Before it creates the tag, the command compares versions. The plugin's manifest, `plugin.json`, and any marketplace entry that lists the plugin must agree on the version, so a release where you bumped one file and forgot the other is caught before tagging.